**Recognizing a cut-off assistant message in the TypeScript Agent SDK**

An interrupt or an abort can stop an assistant message while it is still streaming. The result lacks a `stop_reason`, and the text can break off partway through a word. From Agent SDK v0.3.214, the TypeScript SDK flags this case on the `SDKAssistantMessage` itself with a field that is set to `true` on truncated messages and left off those that finished normally. That field is `aborted`.

```typescript
if (message.type === "assistant") {
  const truncated = message.aborted === true;
}
```